An indie developer built a recipe-planning assistant whose landing page sits on an address shared by every site at her hosting provider. She wants customers' own organizations to be charged for their Claude API requests, so she created a Linked billing app under Claude Platform OAuth, which is in beta. That landing page won't work as the app's homepage when she publishes, because the homepage must be on a domain of her own and a hosting service's shared domain doesn't qualify.

She needs a domain she owns, and she must be able to edit its DNS records, unless her organization has already proven that domain. The homepage also has to be set before publishing. The Claude Console offers two places to enter it: the **Prove your domain** step in the checklist on the app's page, or the app's **Appearance** tab.